# Decision Guide: Built-In or Custom Skills in the Claude Skills Cookbook

Anthropic's Claude Skills Cookbook describes Skills as "expertise packages" that Claude can discover and load dynamically. Each is an organized bundle of instructions, executable code and resources that gives Claude a specialized capability for a specific task. The cookbook covers both built-in skills and skills you write yourself, so the place to look depends on the goal.

**If the goal is a professional document,** the cookbook lists Excel, PowerPoint, PDF and Word among the formats that Skills can create, and it demonstrates built-in skills for Excel, PowerPoint and PDF.

**If the goal is company-specific branding,** go to Notebook 3, "Custom Skills Development" (`notebooks/03_skills_custom_development.ipynb`). Applying company-specific workflows and branding is one of the stated uses of Skills, and this notebook creates a company brand guidelines skill.

**If the goal is analysis or process automation,** the cookbook says Skills can perform complex data analysis and visualization and can automate business processes with domain expertise. For readers who want to write a financial skill of their own, Notebook 3 builds a financial ratio calculator and, as its advanced example, a financial modeling suite.

**If the concern is building a skill well,** the same notebook covers best practices and security considerations.

**Where the files belong.** In the project layout, `custom_skills/` is the folder for your custom skills, and it has three subfolders: `financial_analyzer/`, `brand_guidelines/` and `report_generator/`. Generated files go to `outputs/`. Alongside these sit `notebooks/`, `sample_data/` and `docs/`, plus `requirements.txt` for Python dependencies and `.env.example` as the environment template.